# Troubleshooting: no telemetry arrives from Claude Code cloud sessions

**Symptom:** Local Claude Code sessions appear in your OpenTelemetry backend, but cloud sessions in an Anthropic-hosted environment never produce the `claude_code.session.count` metric, which Claude Code emits when a session starts.

**Cause 1: the variables are only on users' devices.** A shell profile or managed settings file on a laptop doesn't reach cloud sessions or Claude Tag channel sessions, because those run in cloud environments. Set the telemetry variables in server-managed settings or on the environment; for Claude Tag, only the environment's variables work.

**Cause 2: the endpoint uses a blocked port.** A value copied from a local setup often looks like this:

```bash
OTEL_EXPORTER_OTLP_ENDPOINT=http://collector.example.com:4317
```

The session's network blocks ports such as 4317 and 4318. Serve the collector over HTTPS on port 443 and point to it:

```bash
OTEL_EXPORTER_OTLP_ENDPOINT=https://collector.example.com:443
```

**Cause 3: the collector's domain is unreachable.** The export travels through the session's network, so the environment's network access level determines whether it reaches the endpoint's host. When that level excludes the collector's domain, add the domain to the environment's allowlist. Editing server-managed settings won't help here, because none of them adds domains to an environment's network allowlist.

**Cause 4: the session started before the allowlist changed.** A running session's telemetry export ignores later allowlist changes. Start a new session to test the fix. In a Claude Tag channel, send:

```text
@Claude !restart
```

Then check the backend again for `claude_code.session.count`.